"I don't want five paragraphs of impressions," says Gil, an accountant choosing a family vacation. He wants a file with numbers that he can scan, and he wonders what an AI assistant would actually hand back.

When asked in the Claude app to research destinations and create a comparison spreadsheet, Claude produces a multi-sheet spreadsheet file. It contains visual comparisons, detailed ratings across 10+ dimensions, cost breakdowns and direct links to tourism resources. To get it, Gil lists his candidate destinations, gives his travel dates and priorities, and asks for a comparison spreadsheet that shows the options side by side. So that the research uses current information, he toggles Web Search on in the chat bar first. That step does not apply in the new Claude experience, which has no toggle and searches the web when it helps.